**Q: I administer a Team plan. My understanding is that Claude in Chrome reached our plan in December 2025 and that I can switch it off for the whole organization. Correct?**

A: Yes on both points. On December 18, 2025, Anthropic expanded Claude in Chrome, its browser extension, to all paid plans by adding Pro, Team and Enterprise. Admins on Team and Enterprise plans can enable or disable the extension org-wide. They can also configure site allowlists and blocklists, which are lists of websites that are permitted or barred. A separate, undated update at the top of Anthropic's "Piloting Claude in Chrome" announcement says that Claude in Chrome is now generally available.